After a pull request is merged or closed, the Code tab session that it belongs to can be archived without you doing it by hand. To get that behavior in the Claude Desktop app, open **Settings > Code** or **Settings > Claude Code** and switch on the option for it, which is called auto-archive.